Translating short product titles one request at a time is a slow way to get through a large catalog on the Claude API. Grouping several titles into each request, if the task permits, brings the finish closer. Since the model now reads multiple titles together, per-item quality has to be verified on an eval before the change is kept. The name for this grouping is packing.